# How to run a formatter after every edit with a Claude Code plugin hook

A hook is an action that Claude Code performs automatically when an event occurs. These steps add one to an existing plugin so that a bundled script runs each time Claude uses the `Write` or `Edit` tool.

1. Create `hooks/hooks.json` at the plugin root:

```json
{
  "hooks": {
    "PostToolUse": [
      {
        "matcher": "Write|Edit",
        "hooks": [
          {
            "type": "command",
            "command": "\"${CLAUDE_PLUGIN_ROOT}/scripts/format.sh\""
          }
        ]
      }
    ]
  }
}
```

2. Save your script as `scripts/format.sh` inside the plugin, and make the file executable.

3. Leave the escaped double quotes around the path. This `command` has no `args`, so a shell runs it, and the quotes hold the expanded `${CLAUDE_PLUGIN_ROOT}` path together as one shell word. If you supply `args` instead, no shell is involved: each element arrives as one argument and needs no quotes.

4. Load the plugin with `/reload-plugins` or by starting a new session, then ask Claude to edit a file.

5. Look for evidence outside the transcript. When a `PostToolUse` hook exits 0, the transcript displays nothing. Use debug logging, or check whether the script changed the file.

The hook is active as soon as a session loads the plugin. Nobody has to invoke one of the plugin's skills or commands first, so the formatter runs after every matching tool call from that point. If that is too often, tighten the `matcher`, for example to `Edit` alone.